**Interview question with a model answer: "Walk me through attaching a CMEK on Claude Platform"**

*Interviewer:* An organization has created a key in its cloud key service and wants it used as a customer-managed encryption key (CMEK) on Claude Platform. You have the Python SDK. What do you do?

*Model answer:* I start with eligibility. CMEK and the Compliance API both have to be on, and Anthropic must have approved the organization for Access Transparency. I also need an access token scoped `org:admin`.

That token goes in `ANTHROPIC_AUTH_TOKEN`, and I unset `ANTHROPIC_API_KEY`. With both variables present, `anthropic.Anthropic()` sends the API key instead of the token, and the `ant` CLI makes the same choice.

Next I pick the workspace. It must be one that retains data. I would prefer a new one, because whatever a workspace already stores remains under Anthropic's key after the attachment.

Then come three Admin API calls, in order:

1. `client.organization.external_keys.create(...)`
2. `client.organization.external_keys.validate("ekey_<id>")`
3. `client.organization.workspaces.update("<workspace-id>", external_key_id="ekey_<id>")`

*Interviewer:* How do you confirm that the third call worked?

*Model answer:* I pass a workspace ID beginning with `wrkspc_` and read `external_key_id` on the returned workspace, which shows the attached key's ID. I also plan for the possibility that the request is refused.

*Interviewer:* And the risk?

*Model answer:* There is no reversing the attach step. The key also has to keep existing, because once it is deleted Anthropic can't recover the data it protects.